When a multi-round attack on a hard mathematics problem ends, its findings have to be gathered into one document. In the math-proof plugin for Claude Code, that document is `DIR/proof.md` in the run directory. It presents the most complete argument toward the goal in full, briefly records the other routes that deserve mention, and states honestly whatever is still missing. The judge sub-agent of the `/math-proof:siege` skill writes it after the last round, following the text called the DRAFT BRIEF.